A Claude Code self-hosted environment runs cloud sessions on infrastructure that the organization operates. Cloud sessions are Claude Code sessions that run somewhere other than the developer's machine, and by default they execute on Anthropic's infrastructure. With a self-hosted environment, the same sessions execute inside the organization's own network. Developers otherwise get the same experience, apart from the documented availability limits and known issues. The feature is in public beta on Team and Enterprise plans and is off by default.